**Going straight to single sign-on from the work email form**

A tenant administrator or Primary Owner who types a work email into the Claude for Government web sign-in form and clicks **Continue** is sent directly to single sign-on, provided the tenant has configured it. Someone who wants an emailed link instead finds **Email me a sign-in link** beneath that same form. This flow arrived in release 2026.09.22.1, which did away with the **Choose sign-in** page.